Marek maintains a desktop client that connects to many Model Context Protocol (MCP) servers. After he updated his parser, it started crashing on template lists from older servers, because a field it reads first is simply not in their replies.

The field is `resultType`. In MCP specification 2026-07-28 it appears in every `prompts/list` result and tells the client how to parse the result object. Servers that implement this protocol version MUST include it, for example as `"resultType": "complete"`.

Servers on an earlier protocol version do not send `resultType` at all. For backward compatibility, a client that receives a result from such a server MUST treat the absent field as `"complete"`. Marek's fix is to stop rejecting those older replies and to parse them as though `resultType` had the value `"complete"`.